The `user.define_outcome` event is handled according to session status in a Claude Managed Agents (beta) session with async tools. Sent while the session is `running`, the event waits until the turn ends. Sent at `requires_action`, it gets a 400 error. An outcome evaluation follows the same timing as the first case and waits until the turn ends.